At a drug discovery company, analysts have been emailing each other a document of tips for scvi-tools models. Ingrid, the Organization Owner of the company's Claude Team plan, would rather add proper guidance at the organization level in Claude.ai.

The scVI-Tools skill bundle is a single skill with step-by-step workflows, parameter tuning guidance and troubleshooting for scvi-tools models, and Organization Owners on Team and Enterprise plans can upload it for their organization. Ingrid downloads the ZIP for the scvi-tools skill. She first confirms in Organization settings, by searching for "Skills" and clicking the first result, that the switches for skills and code execution are both on. Then she opens her organization's skills and plugins, selects the add button at the top, and uploads the skill ZIP file.